XLSX and CSV are the file formats to use when uploading program data to the Claude app for visualization. The file should have columns for the metrics that the organization tracks, and it should include time periods (quarters, months or years), program names and the specific measurements that stakeholders care about. Completeness pays off directly: the more complete the uploaded data is, the richer the analysis and visualizations that Claude produces from it.